`dashboard_home:read:admin` is a Zoom classic OAuth scope described as "View overview of usage statistics for Meetings and Zoom Rooms". The partner-built Zoom plugin for Claude (anthropics/knowledge-work-plugins) lists seven associated APIs for it: Get issues of Zoom Rooms, Get top 25 Zoom Rooms with issues, List client meeting satisfaction, List Zoom meetings client feedback, Get zoom meetings client feedback, Get meeting quality scores and List the client versions.